`B` is the `geometry_path` value on the claude-for-manufacturing intake form for a line that has a drawing plus a different prior part whose CAD model is named as the starting point. At the design step the prior model is opened, the changes are applied, and the result is saved as a new document. The prior model is never overwritten. If that model is not available, the `rfq-to-quote` skill runs the line as `C2`, the build-from-drawing path, and says so.